**Why does the lineup say "Adaptive" for Claude Haiku 5.5 but "Adaptive (always on)" for others, and where did `budget_tokens` go?**

Claude has two thinking modes. Extended thinking is the manual one, configured with `budget_tokens`, and it belongs to earlier models. Adaptive thinking hands the decision to the model: it chooses how much to think, and you steer it with the effort parameter.

All four models in the current comparison use the adaptive mode. Claude Fable 5.2, Claude Opus 5.6, and Claude Sonnet 5.6 carry the label "Adaptive (always on)". Claude Haiku 5.5 is listed simply as "Adaptive", and adaptive thinking is on by default for it. To control thinking depth on Claude Haiku 5.5, use effort.